Gabriela is building an internal dashboard that shows which workspaces each automated job can reach on the Claude API. A few older entries appear to be enabled nowhere, although those jobs run fine.

Her dashboard reads `FederationRule` objects, the rules that bind external OIDC identities to Anthropic, and each has two similar fields. `workspace_ids` is the array of tagged IDs of workspaces where the rule is enabled. `workspace_id` is a legacy single-workspace binding. Older rules may carry only that legacy binding, which leaves `workspace_ids` empty, so Gabriela shows `workspace_id` for those.

For managing workspace enablement, `workspace_ids` and the `/federation_rules/{federation_rule_id}/workspaces` sub-resource are preferred over the legacy field. Her dashboard also checks `applies_to_all_workspaces`, because when it is true the rule covers every workspace and `workspace_ids` is ignored at exchange time.